Austin Lau's Figma plugin, which generates ad creative variations with a single click, began with documentation that already existed. Lau, a growth marketer at Anthropic with no coding background, pointed Claude Code to the existing Figma API docs. Claude used them to conduct its own research and built a prototype for him to experiment with. According to Anthropic's January 26, 2026 article on its Growth Marketing team, that prototype barely worked, but it was enough to prove the concept Lau had in mind, and it eventually led to a functional product.